Support agents at a video subtitling service can flip an internal switch that flags a studio as qualified for Anthropic's safeguards. The switch calls Anthropic immediately and saves nothing about how the decision was reached.

That flag carries more weight than the tool suggests. On Claude Platform, marking a customer's user profile as eligible for Enterprise Frontier Safeguards (EFS) is a statement to Anthropic with two parts: the platform established the customer's eligibility in the way the EFS terms require, and the platform holds the required records. Anthropic might audit those records.

The subtitling service should let the switch fire only after the eligibility check has been completed for that studio and the records that the EFS terms call for are on file.